Six stablecoin tasks each have a matching skill in one Claude marketplace plugin. Monetizing an endpoint maps to accept-agent-payments, and inspecting wallet limits maps to agent-wallet-policy. Bridging USDC is handled by bridge-stablecoin, while adding USDC to a Circle agent wallet falls to fund-agent-wallet. Calling a paid service uses pay-via-agent-wallet, and retrieving USDC from a legacy Eco deposit uses recover-eco-funds. All six are included in the Circle Skills plugin on claude.com.